`execution_identity`, on the Anthropic Terraform provider's `anthropic_beta_agent` data source, describes the execution principal for a Claude Managed Agents agent's runs through two nested read-only attributes. The first, `aws_role`, contains `role_arn`, a String holding the IAM role's ARN. The second, `service_account`, defines no fields of its own.

```hcl
output "role_arn" {
  value = data.anthropic_beta_agent.example.execution_identity.aws_role.role_arn
}
```